To test a vineyard-tour booking backend offline, a developer needs a realistic fixture of what comes back when a timed agent job is registered. His guessed version uses a bare number as the ID.

In Claude Managed Agents, creating a scheduled deployment (a cron-driven agent run, beta header `managed-agents-2026-04-01`) returns a deployment object whose ID begins with `depl_`. An example response makes a better fixture:

```json
{
  "id": "depl_01xyz",
  "status": "active",
  "paused_reason": null,
  "schedule": {
    "type": "cron",
    "expression": "0 20 * * 5",
    "timezone": "America/New_York",
    "last_run_at": null,
    "upcoming_runs_at": ["2026-05-09T00:00:00Z", "2026-05-16T00:00:00Z", "2026-05-23T00:00:00Z"]
  }
}
```

Here the new deployment is `"active"` and `paused_reason` is `null`. The `schedule` repeats the submitted `type`, `expression` and `timezone`, then adds `last_run_at`, which is `null` in this example, and `upcoming_runs_at`, the next fire times. His tests can assert on the `depl_` prefix and on those echoed values.